**Same shell: a requirement for Docker Compose tunnel recovery**

"Same shell" means the session in which you ran a Docker Compose connect token switch for a Claude Enterprise MCP tunnel. Recovery from a failed second tunnel client must happen there, because the switch set `$NEW` to that client's container ID:

```bash
OLD=$(docker compose ps -aq tunnel-client)
docker compose up -d --no-deps --no-recreate --scale tunnel-client=2 tunnel-client
NEW=$(docker compose ps -aq tunnel-client | grep -v "$OLD")
```

The recovery commands `docker logs "$NEW"` and `docker rm -f "$NEW"` both rely on that variable.